**Q: How does the agent in riv2025-long-horizon-coding-agent-demo find out that its infrastructure has deployed, given that CI does the deploying?**

It polls deploy-state, a parameter in AWS SSM Parameter Store at this path:

```
/claude-code/infra/deploy-state
```

The value is a JSON blob that the `deploy-infrastructure.yml` GitHub Actions workflow writes after AWS CDK deploys succeed. It contains four fields: `ApiUrl`, `FrontendBucketName`, `DistributionId` and `status`. After pushing its CDK stack and stub handlers, the agent polls the parameter until `status=succeeded`, then reads `ApiUrl` and implements the full Lambda handlers. This is how the archived re:Invent 2025 demo bridges CI/CD deployment and the agent's awareness of what is deployed.